**Checklist for a resuming request: blocks, token, beta header. Anything I'm missing? An earlier response in this turn had a `container` field.**

Add the container ID. In a turn that uses Resumable Messages (beta) on the Claude API, a resuming request must include the container ID whenever a response of that turn returned a `container`. It travels alongside `resumption.token`, the token from the latest paused response, and the token doesn't replace it. The rest of your list is right: complete blocks in one `assistant` message and the `resumption-2026-10-08` header. If you plan to resume later, store the request, the complete blocks, the latest container ID, and the last token, which expires after 24 hours.